**`usage.list_cost` and session budgets in multiagent sessions**

`usage.list_cost` is part of the typed per-thread cumulative usage in a Claude Managed Agents (beta) multiagent session. Each worker instance runs in its own session thread, so metering threads individually supports cost attribution across the team. A second mechanism, the session budget, serves as the guardrail on fan-out, meaning the spread of work from an orchestrator agent to many parallel workers.